**Worked example: reading a `ServiceAccountRemoveResponse` from the Claude API**

An administrator removes a service account from a workspace by calling the Claude API's Delete Service Account Workspace Member endpoint, `DELETE /v1/organizations/workspaces/{workspace_id}/service_accounts/{service_account_id}`. The call is made with an OAuth access token that has the `org:admin` scope, since Admin API keys are not accepted. The response object for a removal, `ServiceAccountRemoveResponse`, has this shape, with the IDs abbreviated:

```json
{
  "type": "service_account_workspace_member_deleted",
  "service_account_id": "svac_...",
  "workspace_id": "wrkspc_..."
}
```

The object contains three fields, and each can be checked in turn.

First comes `type`. Its value is `"service_account_workspace_member_deleted"`, and that same value is the default.

Next is `service_account_id`, a string. It is a tagged ID, one that begins with a prefix showing its kind, in this case `svac_...`. The value is the service account ID that the delete request named.

Last is `workspace_id`, also a string. Workspace IDs are tagged `wrkspc_...`, and this one is the workspace ID given in the delete request. Both ID fields therefore correspond to the two parameters in the request path, which lets the administrator match a response to the call that produced it.

Suppose the administrator then runs the same removal a second time by mistake. Removing a service account from a workspace is idempotent, so the repeated request has no effect beyond that of the first.